An operations analyst is mapping where a marketing team loses time and wants a documented example of manual ad production to compare against his own notes.

Anthropic's January 2026 article describes how its growth marketer Austin Lau worked before using Claude Code. For Google Ads text, he opened Google Sheets, brainstormed headlines and descriptions, manually checked character counts, copied and pasted the results into Google Ads, and repeated. Visual ads were more involved. Lau opened Figma, copied an existing frame multiple times, switched to a Google Doc to grab headline copy, switched back to Figma to paste it in, and went around again. He did this across ten or more variations and multiple aspect ratios. "All that time adds up very, very quickly," Lau said. These two routines were the ones he later replaced with workflows built in Claude Code.